A Windows administrator at an insurance broker wrote a PowerShell script that prints a fresh collector token. Short sessions report fine, but the token is never renewed during long ones.

The cause lies in how Claude Desktop on 3P (third-party deployments) runs the `otlpHeadersHelper` script, which prints OpenTelemetry collector headers as JSON. Normally, chats, tasks and Code sessions run it again as tokens rotate, and if it fails they send no telemetry until it works.

SSH sessions, WSL sessions, and any that use the `grpc` protocol or a `.ps1` file behave differently. The app runs the script once, at the start. If that run fails, telemetry is sent without the script's headers, and so are the app's own events.

On Windows the helper should be an `.exe`, `.cmd` or `.bat` file, so the administrator replaces her `.ps1` file with one of those.